Hand-editing tokens and firing them with curl is how a developer at a hotel group has been checking that the housekeeping MCP gateway rejects bad ones. It is slow work, and he keeps forgetting cases.

His self-hosted Claude Managed Agents server binary includes `check-gateway`, a command that sends an MCP gateway both valid and invalid agent identity tokens (the signed JWTs that name an agent):

```bash
./cma-server check-gateway -config check-gateway.yaml -agent agent_011CYm1BLqPXpQRk5khsSXrs \
  -url https://mcp-gateway.example.com/tickets
```

`-config` points to a settings file made for this command, and `-url` is the gateway address under test. The value of `-agent` should be the ID of an agent that the gateway allows. When root owns the signing key, he runs the command with `sudo`. A run tests the `Authorization` header by default and sends no vault credential.